On Deepak's laptop the agent works. On the company's CI runners, where the package manager is configured to skip optional dependencies, the same TypeScript code fails at once with `Native CLI binary for <platform>-<arch> not found`.

The error comes from the TypeScript Agent SDK. The SDK delivers its native Claude Code binary as an optional dependency, so a package manager that skips those leaves the SDK with no binary to launch. The fix is to install Claude Code separately on the runner and set the `pathToClaudeCodeExecutable` option to that `claude` binary:

```typescript
import { query } from "@anthropic-ai/claude-agent-sdk";

for await (const message of query({
  prompt: "Hello",
  options: { pathToClaudeCodeExecutable: "/path/to/claude" },
})) {
  console.log(message);
}
```

Deepak replaces the placeholder `/path/to/claude` with the real location of the binary on his runners, and the SDK uses it in place of the missing bundled one.